Runners training for a first 10K type their worries into a coaching app: "I walked half of today's run, so I guess I'm not cut out for this." The replies are accurate, but they jump straight to pacing advice, and the product team wants something closer to a friendly coach.

The app uses Claude Opus 4.8, whose writing tends to be direct and light on validation-forward phrasing (wording that affirms the person first). When a product's voice is warmer or more conversational than that baseline, a short instruction in the prompt asks for it:

```text
Use a warm, collaborative tone. Acknowledge the user's framing before answering.
```

The first sentence sets the overall register. The second sets the order of the reply, so that Claude Opus 4.8 recognizes how the runner sees the bad day before it offers training advice.